**Q: Installed the Kemory Plugin, but no memory tools are showing up. The setup skill is only for the first connection, so it won't help here, correct?**

It will, because `kemory-setup` covers diagnosis as well as first-time setup. According to the Kemory Plugin's Claude marketplace listing, the skill gets Kemory, the persistent memory behind the plugin, connected after the plugin is installed. It also diagnoses three kinds of trouble: the `kemory_*` tools are missing, the MCP server is unauthorised, or context injection is silent. Missing memory tools are the first item on that list, so `kemory-setup` is the skill meant for your situation.